Priya's export of members' Claude spending caps at her insurance company stops after the first batch. When she narrowed the user filter and reused the saved token, she got a 400: "cursor does not match current query parameters".

In the Claude Enterprise Admin API (public beta, Enterprise plans with usage credits enabled), `GET /v1/organizations/spend_limits/effective` and `GET /v1/organizations/spend_limit_increase_requests` are paginated with an opaque cursor. The first request returns up to `limit` rows plus `next_page`. She passes that value unchanged as `page` and repeats until `next_page` is null.

```
GET /v1/organizations/spend_limits/effective?page=<next_page>
```

A cursor is bound to the filters that issued it. After changing `user_ids[]`, `status[]` or `actor_ids[]`, she must start a new sequence from the first page. She should never parse, modify or construct the cursor string herself.